Any paid Claude plan gave access to three things as of February 5, 2026: the Claude Opus 4.6 model, Cowork in the desktop app, and Claude in Excel. One newly launched product required more than that. Only Max, Team, and Enterprise users could use the research preview of Claude in PowerPoint at that time.